Engineers on Grace's team work with very large codebases in Claude Desktop, and they keep picking the standard version of a model by habit when they meant to choose the 1M context window. Grace has been sending reminders and would prefer a picker without that choice.

Because her company serves Claude Desktop from a Claude apps gateway, she can change the picker by policy. Setting `modelPrefer1mContext` to `true` in the policy's `desktop` block makes Claude Desktop show only the 1M option:

```yaml
managed:
  policies:
    - match: {}
      desktop:
        modelPrefer1mContext: true
```

Here `match: {}` is the catch-all policy. Members' machines need Claude Desktop 2.31226.0 or later. The 1M option itself is a model's `[1m]` variant, which the gateway offers automatically for capable models from Claude Code v2.1.284 on the gateway server.